**New to the Claude API here. Is "effort" just a nicer name for picking a smaller model?**

No, the model stays the same. Effort is a request setting, sent as `output_config.effort`, that scales two things: how deeply the model thinks and how deep it goes with tool calls. Turning it down trades some capability for lower cost, which is why teams test it with an effort sweep, meaning the same sample requests run at several levels and scored on an eval.

Check one thing before you plan that sweep. Only some Claude models expose an effort parameter, so look up your target model on Anthropic's Effort Parameter page and confirm that it supports the setting.